A quantitative researcher once told his agent to work hard on every call. Later he deleted that line from the Terraform file, expecting a return to the default, yet the stored setting did not change.

The line was `model.effort` in the `anthropic_beta_agent` resource of the Anthropic Terraform provider (public beta). It sets how hard Claude works on each inference call for a Claude Managed Agents agent. The options are `low`, `medium`, `high`, `xhigh` and `max`, each written as a nested block:

```terraform
model = {
  id     = "claude-opus-5-5"
  effort = { high = {} }
}
```

Omitting `effort` has different effects at different times. On create, it resolves the per-model default. On update, it leaves the stored value unchanged, unless the model `id` changes. Since he kept the same `id`, the old value stayed. To lower it, he writes a level explicitly, such as `effort = { medium = {} }`.